**Worked example: tracing memory store calls to their IAM actions**

A team on Claude Platform on AWS runs a cleanup job against memory stores, the resources under `/v1/memory_stores` that hold individual memories and memory versions. The job's AWS IAM principal is broadly allowed, with one deny on `aws-external-anthropic:Delete*`. Each call is checked against its action.

| Step | Route | Action | Blocked by the deny? |
| --- | --- | --- | --- |
| Find stores | `GET /v1/memory_stores` | `ListMemoryStores` | No |
| Read memories | `GET /v1/memory_stores/{id}/memories` | `GetMemoryStore` | No |
| Read history | `GET /v1/memory_stores/{id}/memory_versions` | `GetMemoryStore` | No |
| Remove one memory | `DELETE /v1/memory_stores/{id}/memories/{id}` | `UpdateMemoryStore` | No |
| Redact a version | `POST /v1/memory_stores/{id}/memory_versions/{id}/redact` | `UpdateMemoryStore` | No |
| Archive the store | `POST /v1/memory_stores/{id}/archive` | `ArchiveMemoryStore` | No |
| Delete the store | `DELETE /v1/memory_stores/{id}` | `DeleteMemoryStore` | Yes |

Only whole-store deletion is stopped. Removing one memory uses the HTTP `DELETE` method, but the IAM wildcard matches action names, and that route's action is `UpdateMemoryStore`.

Swap the deny for `Create*` and the pattern repeats. `CreateMemoryStore` (`POST /v1/memory_stores`) is blocked, while adding a memory with `POST /v1/memory_stores/{id}/memories` goes through. `UpdateMemoryStore` also authorizes editing a memory and editing the store itself at `POST /v1/memory_stores/{id}`.

If the job only needed `GetMemoryStore` to read metadata, memories, and version history, the `Get*` wildcards in `AnthropicReadOnlyAccess`, `AnthropicInferenceAccess`, or `AnthropicLimitedAccess` would supply that action.